# Which Claude API webhook event answers your question?

Claude API webhooks (beta) name each event as a resource prefix, a dot and an action. The name arrives in the payload's `data.type` field. This guide covers four of the resource families: agents, environments, deployments and deployment runs.

**To keep an inventory of agents current,** handle `agent.created`, `agent.updated`, `agent.archived` and `agent.deleted`. All four identify the agent that triggered the event through `agent_id`.

**To follow environments,** use the same four actions under a different prefix: `environment.created`, `environment.updated`, `environment.archived` and `environment.deleted`. The identifying field is `environment_id`.

**To know whether a deployment has been paused,** handle `deployment.paused` and `deployment.unpaused`. Agents and environments have no such pair. The deployment family has six events in total, the other four being `deployment.created`, `deployment.updated`, `deployment.archived` and `deployment.deleted`, and each one carries `deployment_id`.

**To learn how an individual run went,** look to the separate `deployment_run` prefix. Its three events are `deployment_run.started`, `deployment_run.succeeded` and `deployment_run.failed`. An alert on failed runs belongs on `deployment_run.failed`. These events give you `deployment_run_id` but define no `deployment_id`, so the payload alone does not name the deployment behind the run.

| Family | Number of events | ID field in `data` |
|---|---|---|
| Agent | 4 | `agent_id` |
| Environment | 4 | `environment_id` |
| Deployment | 6 | `deployment_id` |
| Deployment run | 3 | `deployment_run_id` |

Archiving and deleting are reported as distinct events for agents, environments and deployments, so a handler interested in both must match both names.